# Questions and answers: where and when a Claude Tag Google Cloud identity applies

A Google Cloud identity connection is one of Claude Tag's federated connections: Claude exchanges a short-lived identity token at your workload identity pool instead of holding a service account key.

**Can I try the connection in a direct message with `@Claude`?**
No. A direct message is a personal session, and federated connections function only in agent sessions, such as a Slack channel. Run the test in a channel where the connection applies.

**I edited my VPC Service Controls perimeter and Claude is still refused. Did I get the rules wrong?**
Not necessarily. A change to a perimeter can take as long as 30 minutes to apply. The way to confirm the rules is to have Claude rerun the request that failed.

**How do I disconnect the identity, and how fast does that work?**
In the **Cloud roles** table, click **Remove** on the identity's row and confirm with **Remove role**. Claude stops using the identity in about a minute, and the connection is taken out of its bundle.

**Do threads that are already open keep access?**
They don't. Removal affects existing threads and new threads alike.

**Does removal revoke credentials that Google already issued?**
It doesn't. Google continues to honor a credential from an earlier exchange until that credential expires.

**What ends the trust in Google Cloud itself?**
Deleting the workload identity provider does, and so does removing the IAM bindings. If you created VPC Service Controls rules for the identity, delete the ones that nothing else depends on.